A security operations lead is tired of alerts that turn out to be nothing. Before she considers an automated attacker for her live systems, she wants numbers on scale and accuracy.

Wiz reported such numbers for Wiz Red Agent, its AI-powered attacker built on Claude Opus, in Anthropic's article of May 21, 2026. At that date the agent was running continuous pentesting (penetration testing) in customer production across more than 150,000 production assets a week. Wiz said it surfaced thousands of validated high- and critical-severity findings weekly, with zero false positives.

Validation addresses her complaint directly: each finding came with proof of exploitability and with business context from the Wiz Security Graph. The figures are Wiz's own early results, measured in customer production.